**Deciding whether to take AI Fluency for Scientists**

Claude Academy offers AI Fluency for Scientists, a course in beta that gives scientists a structured way to learn an AI-fluent approach to their work. Four questions settle whether it fits.

**Is it written for you?** The audience is working scientists in the life sciences. Bench, computational and clinical scientists are all included. Someone who has never used an AI tool can take it, because no AI experience is required.

**Do you have the time?** The total is about 3 hours, spread over 40 lessons. A single lesson lasts 2 to 7 minutes, so the course fits short daily sittings: one module every weekday gets you to the end in about eight weeks.

**Do you want to practice, or only to read?** Most lessons are hands-on exercises done in Claude, so the course suits a learner who is ready to work in Claude while learning.

**What do you need at the end?** If the answer is a credential, note that the course has no completion badge. If the answer is working tools, you build three:

- A workspace where Claude already knows your research, so that you stop explaining it.
- An agent that finds the new papers in your field and reports to you every week.
- A benchmark of five tasks that shows whether a new model is better at your work.

A life scientist who wants those three tools and can spare a few minutes each weekday is the learner the course describes. It is at academy.claude.com/courses/ai-fluency-for-scientists.